Each night, a community radio station's agent opens the playout software on a studio PC, looks at the screen and drags tomorrow's shows into their slots. It runs on Claude Fable 5.1 through Claude in Microsoft Foundry, and the volunteer who maintains it wants to know what to declare once it runs on Claude Fable 5.2.

That screen control is Claude's computer use feature, and the agent currently declares the earlier tool, `computer_20251124`. For Claude Fable 5.2, the replacement is the computer use toolset, `computer_toolset_20260801`. The volunteer declares the toolset in place of the old tool when changing the model ID to `claude-fable-5-2`.

The change is required because Claude Fable 5.2 answers `computer_20251124` with a 400 error on Microsoft Foundry, as it does on the Claude API, Claude Platform on AWS and Google Cloud. Amazon Bedrock is the only platform where the switch isn't needed.